Inventory, inventory levels, locations and lots are the four subjects named in the inventory tools that Claude gets for a merchant's ShipBob account. Each subject has two tools, a base one and a variant ending in `-by-inventoryid`:

```
inventory-get-inventory
inventory-get-inventory-by-inventoryid
inventory-get-inventory-level
inventory-get-inventory-level-by-inventoryid
inventory-get-locations
inventory-get-locations-by-inventoryid
inventory-get-lots
inventory-get-lots-by-inventoryid
```

Together these eight make up the inventory group of the ShipBob connector, which ShipBob builds and maintains and lists in the Claude marketplace.